**`mcp_servers` limits on Amazon Bedrock**

`mcp_servers` is the optional array that lists the MCP (Model Context Protocol) servers a Claude Managed Agents agent connects to, set in the beta Create Agent endpoint (`POST /anthropic/v1/agents`) on Amazon Bedrock. It holds a maximum of 20 servers, and their names must be unique within the array. Each listed server has to be referenced by an `mcp_toolset` in the agent's `tools`. A server that nothing references is rejected.